**`fine-grained-tool-streaming-2025-05-14`, `tool_choice`, and duplicate `browser` tools**

The `fine-grained-tool-streaming-2025-05-14` beta header can't be sent on a Claude API request that declares the browser use toolset, `browser_toolset_20260801`. When such a request streams, each member tool's `input` arrives as one complete `input_json_delta`. A `tool_choice` of type `tool` is also rejected if it names `browser` or any member, such as `screenshot`. Finally, the request can't hold a second browser toolset entry or another tool named `browser`. All of these cases return `invalid_request_error`.